"Meet Claude Cowork" is the opening part of the Claude Academy course "Introduction to Claude Cowork". It contains four lessons: "What is Claude Cowork", "Setting up Claude Cowork", "What Claude Cowork can do for you" and "Hand Claude Cowork your first task". In order, these cover what the product is, how to set it up, what it is able to do for a user, and how to give it a first task.